Six dimensions each get a named winner when a user's site is set against competitors: keyword count, content depth, publishing frequency, backlink signals, technical score, and presence in search results page (SERP) features. In the same report, every technical check is marked Pass, Fail or Warning. These two tables, the Competitor Comparison Summary and the Technical SEO Checklist, are outputs of the `/seo-audit` skill in Anthropic's marketing plugin.